**Decision guide: who can resolve a Claude Desktop connection error on Google Cloud (Anthropic managed)?**

When Claude Desktop on 3P fails to reach Claude Models on Google Cloud (Anthropic managed), the Claude API that Anthropic operates and bills through Google Cloud, the error suggests whom to involve. In-app Google sign-in, mentioned below, is the browser-based method that uses an OAuth client and requires Claude Desktop 19.28495.1 or later.

**Start with the user when:**

- The error is `Claude didn’t get the access it needs`. Google's permission page has a checkbox, and the question is whether the user selected it.
- In-app Google sign-in returns HTTP 401 or reports an expired session. Signing in again is the first step.

**Bring in your Google administrator when:**

- That HTTP 401 or expired session continues after the user signs in again. Ask whether a Context-Aware Access rule is blocking the OAuth client.
- Google displays an "Access blocked" page. The administrator must have allowed the OAuth client. Two other checks belong to this error as well: the OAuth client ID has to be right, and the client's user type has to include the person who is signing in.

**Look at the Google Cloud project when:**

- The response is HTTP 403. Make sure that Claude Desktop has the right project ID, then check that `claude.googleapis.com` is enabled on that project and that the connecting account has `roles/claude.user` on it. Each person or service account that connects needs this role, and it applies to every workspace in the project.